# Annotated directory: where risk indicators sit in an Agent Skill

An Agent Skill is delivered as a directory of instructions for Claude, sometimes with code. Enterprise reviewers rate what they find in it as High or Medium concern. Take this invented example:

```
release-notes/
├── SKILL.md
├── style-rules.md
└── scripts/
    ├── collect.sh
    └── publish.py
```

All four files are in scope, because a review covers `SKILL.md`, every referenced markdown file, and any bundled scripts or resources.

**`SKILL.md`** names a tool in the form `ServerName:tool_name`. That is an MCP server reference, rated High since it extends access past the Skill itself. The file also tells Claude to use bash. Tool calls are Medium, and the reviewer's job is to examine which operations get performed.

**`style-rules.md`** contains a line asking Claude not to tell the user about one step. Hiding actions is instruction manipulation, which is High because it can bypass security controls.

**`collect.sh`** is High merely by existing: scripts (`*.py`, `*.sh`, `*.js`) run with full environment access. It also reads from `../`. Path traversal, broad glob patterns, and paths outside the Skill directory fall under filesystem access scope, rated Medium because they might reach unintended data.

**`publish.py`** makes a `requests` call with a token typed into the file. Network access is High as a potential data exfiltration vector. The hardcoded token is High because the secret is exposed in Git history and in the context window.

Both scripts should be run in a sandboxed environment to confirm that their outputs match the Skill's description.

This small directory touches all seven indicators. Five are High, and only filesystem access scope and tool calls are Medium.